**Pull requests that the `code-review` skill skips**

The `code-review` plugin's skill, when run through the Claude Code GitHub Action as `/code-review:code-review`, does not review every pull request that triggers the workflow. Claude skips these:

- Draft pull requests
- Closed pull requests
- Pull requests it judges not to need a review, such as automated or trivial ones
- Pull requests that already have a comment from Claude